A publisher disconnected Marco's manuscript-review app from its Claude Console organization at noon, then noticed a charge for a long review that had started a moment earlier. The editor asks Marco whether something went wrong.

Nothing did. Under linked billing, the beta feature through which Anthropic bills a linked customer for a platform's requests, unlinking usually stops new calls within about 10 seconds. Calls already running finish and are billed to the customer, which accounts for the review. After that, customer-paid requests for the publisher are refused with a 403 error. Marco's app should respond by showing the publisher a clear message about what happened and a way to link again, such as the same "Link your Claude organization" button that started the connection.